Two dark shades sit side by side in a planetarium educator's slide template, one purple and one bluish. She can't tell which should be the foundation of each slide and which should sit a step lighter.

Her template follows Midnight Galaxy, a presentation theme in the theme-factory skill of Anthropic's anthropics/skills repository, and the theme assigns each color a role. Deep Purple, `#2b1e3e`, is the "Rich dark base". Cosmic Blue, `#4a4e8f`, is the "Mystical mid-tone".

That settles her question. She treats `#2b1e3e` as the base of each slide and uses `#4a4e8f` where she needs a middle tone between that dark base and the theme's two remaining colors, Lavender (`#a490c2`) and Silver (`#e6e6fa`).